If Department or Cost center is missing as a choice when delegating smart reports in Claude Enterprise, check the identity provider: those two options appear only when it provisions members through SCIM with department or cost center attributes. Group, the third option, uses what is defined in Organization settings > Groups. The selected values, capped at 50 of each kind per person, form the delegate's scope.